**How would I write, in Python, an agent that searches two sites with US-localized results and keeps fetched pages from flooding the context?**

Use `client.beta.agents.create` from the Python SDK for Claude Managed Agents (beta header `managed-agents-2026-04-01`), with one `configs` entry per web tool:

```python
client = Anthropic()

agent = client.beta.agents.create(
    name="Research Agent",
    model="claude-opus-5-6",
    tools=[{
        "type": "agent_toolset_20260401",
        "configs": [
            {
                "name": "web_search",
                "allowed_domains": ["docs.example.com", "arxiv.org"],
                "user_location": {
                    "type": "approximate",
                    "country": "US",
                    "timezone": "America/Los_Angeles",
                },
            },
            {
                "name": "web_fetch",
                "blocked_domains": ["ads.example.com"],
                "max_content_tokens": 50_000,
            },
        ],
    }],
)
```

Search reaches only the two listed sites, and `user_location` localizes its results. Fetch has a separate list that blocks `ads.example.com`, while `max_content_tokens` caps the fetched page content included in the context at 50,000 tokens.